**Normally an allowed host accepts any request from the sandbox. So putting `go.dev` and `proxy.golang.org` on my list should unlock them fully?**

Go is the exception to that rule. Under `limited` networking in Claude Managed Agents (beta), a host in `allowed_hosts` ordinarily accepts any request, uploads included. Go's module services and sites, among them `proxy.golang.org`, `goproxy.io` and `go.dev`, accept only some `GET` and `HEAD` requests, and adding them to `allowed_hosts` leaves that restriction in place. If your agent sends these hosts other kinds of requests from a `limited` sandbox, no allowlist entry will make them go through.